Claude Code in the terminal is covered by the Business Associate Agreement (BAA) under the unified HIPAA configuration on Claude Enterprise plans on two conditions: members sign in with their Claude Enterprise account, and Claude Code connects directly to Anthropic. Other setups are available but not covered, so keep protected health information (PHI) out of them. They are Claude Code through a cloud provider, LLM gateway, or custom base URL; the extensions for VS Code and JetBrains; and Claude Code with a Claude Console API key, unless that Console organization has zero data retention (ZDR).